# Code review: a loop that resends its whole history

**Context.** The pull request is a Python agent loop on the Claude Messages API for `claude-sonnet-5-5`, with server-side tools and server-side compaction (beta `compact-2026-01-12`). After each call it does this:

```python
messages.append(
    {
        "role": "assistant",
        "content": [b.model_dump(exclude_none=True) for b in response.content],
    }
)
```

**Approved: the round trip.** One call may run many tool iterations on the server and then checkpoint with `stop_reason="pause_turn"`. Appending the content as an assistant turn and calling again until `end_turn` is the correct client behavior.

**Change requested: the list only grows.** When the conversation hits the compaction threshold, a separate model call writes a summary and the agent resumes from it. Everything ahead of the newest `compaction` block has been discarded by the server at that point. Sending it again is pure overhead, and a long run can push the request body past the 32 MB limit.

Please add the helper from the Claude Cookbook's agentic search harness and apply it after every append:

```python
def truncate_to_last_compaction(messages: list[dict]) -> list[dict]:
    for mi in range(len(messages) - 1, 0, -1):
        content = messages[mi].get("content")
        if not isinstance(content, list):
            continue
        for bi in range(len(content) - 1, -1, -1):
            blk = content[bi]
            if isinstance(blk, dict) and blk.get("type") == "compaction":
                trimmed = {**messages[mi], "content": content[bi:]}
                return [messages[0], trimmed, *messages[mi + 1 :]]
    return messages

messages[:] = truncate_to_last_compaction(messages)
```

**Points to preserve when you adapt it.** Both loops walk backwards, so the first match is the most recent block whose `type` is `"compaction"`. The result always starts with `messages[0]`, the original user prompt, so that the request still opens with a user turn. A list with no compaction block is returned unchanged.